A developer who has heard that Claude supports tools, or who has come across the terms context management and structured outputs, may want to know what else is on offer before designing an application on the Claude API. Those three capabilities are only part of what Claude Platform provides. To browse them together with every other Claude capability, the developer opens the Features overview. Comparing Claude models by capability and cost is a different job, handled by the Models overview.